**Decision guide: should you narrow Claude Opus 5.6's research?**

Given search or document tools, Claude Opus 5.6 can read more on some tasks than Claude Opus 5.5 does, and at times more than the task calls for. A short system prompt passage reins this in:

```text
Keep each tool output small. Use narrow search terms and print only the few lines or the one section you need. Widen only if the first look misses. The reader sees only your final answer, not your research, so anything you found and left out is lost to them.
```

Four questions decide whether and how to use it.

*Does your application call the Claude API directly?* The passage is meant for such applications. Claude Code builds its own prompts and requests, so it doesn't need the addition.

*Is the work coding?* If so, skip the passage, because it isn't recommended for coding.

*Have you seen the excess reading?* Add the text only if you have. When you do, it goes at the start of the system prompt.

*Can you accept the trade-off?* Anthropic's testing found that the text reduced needless research and lowered cost by 10–33 percent on document and research tasks. The same testing showed slightly lower scores on web research and workflow evaluations, so measure quality on your own tasks.

Timing also matters. Introduce the passage into the system prompt of new conversations only, since altering a system prompt mid-conversation can fail the prefix check and produce a 400 error. A conversation that has already begun should get the instructions in a new message.